When the National Weather Service API answers the Go Model Context Protocol (MCP) weather server with anything but `http.StatusOK`, the error reports both the status code and the response body, formatted as `"HTTP error %d: %s"`. Problems building the request, sending it or decoding its JSON instead come back with the underlying cause wrapped through `%w`. All of these errors originate in the `makeNWSRequest` helper, for example:

```go
req, err := http.NewRequestWithContext(ctx, http.MethodGet, url, nil)
if err != nil {
	return nil, fmt.Errorf("failed to create request: %w", err)
}
```

A send failure uses `"failed to make request to %s: %w"`, and a decoding failure uses `"failed to decode response: %w"`.